**Passing a pull request to `/code-review ultra`**

`/code-review ultra` followed by a PR number makes ultrareview, Claude Code's research preview cloud review, examine that pull request on `github.com` instead of a local branch.

```text
/code-review ultra 1234
```

The command also accepts `#1234`, `PR 1234` and pasted PR URLs. A pasted URL carries a restriction: it must point to the repository in your current directory.